The Console Admin API key suits two situations in a Claude Console organization: an automated job that has no identity provider, and a tool that takes only a key. The token with the `org:admin` scope suits two others: an automated job whose platform does have an identity provider, and a person working at a terminal. Both credentials manage the whole organization.